**A worker box is sluggish. With the bash tool enabled, which commands would help Claude see what's going on?**

System tasks are a standard use of the bash tool on the Claude API. `df -h && free -m` reports disk and memory usage, and `ps aux | grep python` finds running Python processes. For environment setup, `export PATH=$PATH:/new/path && echo $PATH` adds a directory to the path and prints the result. That change carries over to later commands as long as your application keeps the same bash process alive.

Claude only requests these commands, and your application runs them in a session it owns. Run that session in an isolated environment, such as a container or virtual machine, as the least-privileged user that can do the work, and validate commands with an allowlist.